**Finding a Claude Code session by its GitLab merge request URL**

To jump to the background session tied to a GitLab merge request, a user can paste the merge request's URL into the dispatch input at the bottom of the session list. This worked for linked sessions starting with Claude Code v2.1.233; earlier, the match succeeded only if the URL appeared in the session's first prompt. The same version relabeled such rows from `#1234` to GitLab's `!1234` form. Both changes landed in agent view, the research-preview feature started with `claude agents`.